"What's waiting" is the overview mode of the `supervisor-review-queue` skill in Anthropic's legal-clinic plugin. It opens with the pending count and the oldest item's age in hours, followed by a deadline-sensitive table, a standard table with identical columns, and a breakdown by student meant to reveal who is queueing a lot or might need a check-in.

```markdown
**Pending:** [N] | **Oldest:** [N] hours

### 🔴 Deadline-sensitive
| ID | Type | Client | Student | Why flagged | Waiting |
|---|---|---|---|---|---|
```

A separate mode, reviewing one item, displays its full content, the reason it was flagged and the student's notes.